**The Todoist plugin in the Claude marketplace**

Todoist is one of the plugins listed in the Claude marketplace, at claude.com/marketplace/plugins/todoist. Its one-line description reads "Search, complete, and manage your tasks in Todoist", and the listing carries an "Add to Claude" link for adding the plugin to Claude.

The listing frames the plugin as help with productivity and time blocking. By its account, Claude provides that help in three ways: it searches the user's current tasks, it completes them, and it handles the general management of tasks in Todoist.

The plugin's individual operations appear on the listing as named tools, and there are 24 of them. They extend past tasks to projects, sections, comments, activity, collaborators, assignments and workspaces.

Five of the 24 tools have tasks in their names:

- `add-tasks`
- `complete-tasks`
- `find-tasks`
- `find-tasks-by-date`
- `find-completed-tasks`

These names line up with the verbs in the plugin's description. Three of the five begin with `find-`, which corresponds to "search", while `complete-tasks` corresponds to "complete". The fifth, `add-tasks`, is named for adding tasks. The other 19 tools are named for other Todoist objects or carry general names.